# Listing lapsed attestations with cURL and jq

To find visible attestations that no longer affect a control's result, call the Compliance API Security posture endpoint and filter on the attestation's `state`. The Compliance Access Key needs `read:compliance_org_data` or `read:org_audit`.

```bash
curl --fail-with-body -sS \
  "https://api.anthropic.com/v1/compliance/organizations/91012d09-e48b-438e-a489-1bebfd8fa6f9/security_posture" \
  -H "x-api-key: $ANTHROPIC_COMPLIANCE_ACCESS_KEY" \
  -H "anthropic-version: 2026-10-21" |
jq '.controls[]
  | select(.attestation != null)
  | select(.attestation.state != null and .attestation.state != "in_force")
  | {id, status, rating,
     state: .attestation.state,
     attested_at: .attestation.attested_at,
     comment: .attestation.comment,
     user_id: .attestation.attested_by.user_id}'
```

1. **Read the reason.** `review_due` says that the end date has come. `setting_changed` says that the check fails on a different value from the accepted one, or that the accepted risk was already recorded as ended. `check_passing` says that there is no risk left to accept. Only one reason is given, with `check_passing` first, then `setting_changed`, then `review_due`.
2. **Read the result.** For these entries, `status` and `rating` are what the control would have with no attestation.
3. **Expect empty columns.** `attested_at` is the RFC 3339 UTC time of the attestation. `comment`, limited to 2,000 characters, is `null` without a saved comment or unless `comments_status` is `available`.
4. **Check the key if `user_id` is missing.** `attested_by` requires `read:compliance_user_data` or `read:org_audit`. It is also `null` for an account that is deleted or being deleted, and where the endpoint does not return who attested for the organization. Otherwise its `type` is `user_actor`, and the ID starts with `user_`.

The list is incomplete by design. A lapsed attestation appears only if it is of a kind that the response normally shows, and the kinds it leaves out, such as Failed, remain `null`.